Users who never received per-user settings would open the Claude Office add-in with no config if those settings live in per-user extension attributes (values such as a gateway token, written per user with `az rest PATCH`). For that reason, once such attributes have been written, the `/claude-for-msft-365-install:setup` wizard says to choose **Specific users/groups** and include exactly the people who were PATCHed. When nothing varies per user and every value sits in the manifest, **Entire organization** works. The choice is made on the Users screen of the Microsoft 365 Admin Center upload flow.